**Q: I'm new to the Claude Tag API. The detach URL has a `bundle_id` slot. What goes in it, and how do I know I have the right kind of value?**

Put the Bundle's own identifier there. In the beta Detach Bundle endpoint of the Claude API, `bundle_id` is a string path parameter, and Bundle identifiers start with `capp_`. That prefix is a quick check: a value beginning with `btgt_` is a Bundle Target identifier and belongs in the other slot, `target_id`. The full route looks like this:

```
DELETE /v1/organizations/claude_tag/bundles/{bundle_id}/targets/{target_id}
```

The request detaches the Bundle named by `bundle_id` from the Slack channel or Slack workspace that the target refers to.